A non-lawyer holding an unreviewed draft brief needs something concise to take to counsel. One page does the job: the drafted portion, how it links to the case theory, the authorities behind it, open `[VERIFY]` / `[UNCERTAIN]` / `[CITE NEEDED]` flags still awaiting confirmation, and questions to raise before filing. The page also names the risks, which are a factual misstatement, an unsupported citation, or an argument outside the theory. Claude produces this summary when attorney review has not happened, as directed by Anthropic's brief-section-drafter skill in the claude-for-legal litigation-legal plugin.